Very hard tasks, such as planning a no-downtime move of a 2 TB database table, can benefit when Claude thinks about them. A developer who wants the model itself to decide whether a request needs thinking, and how far to take it, uses adaptive thinking. On a model that supports it, such as Claude Opus 4.8 (`claude-opus-4-8`), the Messages API request carries this setting:

```json
{"thinking": {"type": "adaptive"}}
```

The choice of timing and amount then rests with Claude Opus 4.8.